The reg-gap-analysis skill in Anthropic's claude-for-legal privacy-legal plugin includes a research-connector pre-flight. Before emitting the remediation plan, Claude is told to check whether a legal research connector is reachable for the session: Westlaw, an EUR-Lex or regulator-site connector, or any firm-configured research MCP. If none is configured, or none returns results, Claude is to record that in the **Sources:** line of the reviewer note. The skill forbids a standalone banner above the output, and per-citation `[model knowledge — verify]` tags remain inline.